One header fewer was needed from December 16, 2026 by code that works with telemetry destinations on Claude Platform. While the feature was in beta, such requests had to include `telemetry-destinations-2026-08-11`. After that date the telemetry destinations API accepted requests without it. The feature that left beta and brought this change was OpenTelemetry export.